# Keyboard and screen reader guide to Claude Desktop v18.19841.1

Three changes in Claude Desktop v18.19841.1 (2026-12-01) affected people who work without a mouse.

## Answering approval cards

An approval card is where you allow or deny something that Claude wants to do, such as using a tool.

| Key | Behavior after the release |
|---|---|
| Cmd+Enter (macOS), Ctrl+Enter (Windows and Linux) | Usually no longer needed a second press, and allowed from an empty message box |
| Esc | Denied from an empty message box |
| Number keys | Answered a tool's approval card only while the card had keyboard focus |

A number key that does nothing on a tool's card is a reason to check where keyboard focus is.

## Moving into and out of artifacts in Cowork

Live artifacts in Cowork became reachable from the keyboard. In third-party deployments, the same access was added for designs and slide decks. The sequence has three steps:

1. Press Tab until you reach the artifact.
2. Press Enter to go in.
3. Press F6 or Esc to come back.

## Using a screen reader

VoiceOver commands stopped opening Quick Entry. Names were added to Quick Entry's controls on macOS and to its window on Windows and Linux. Two error screens, the "Couldn't connect to Claude" screen and the crash screen, began taking focus when they appear. After a screen reader lands on a blank area, pressing Tab brings you back to Claude.